**Q: All-AWS team. There seem to be several ways to call Claude here, so which of them let us resume a paused turn?**

Three AWS options offer Resumable Messages, all in beta, and two carry restrictions:

| Platform | Conditions |
|---|---|
| Amazon Bedrock | Not available in AWS GovCloud |
| Amazon Bedrock (bedrock-runtime) | InvokeModel only, not Converse; not available in AWS GovCloud |
| Claude Platform on AWS | Offered in beta |

In practice, a bedrock-runtime integration has to make its calls through InvokeModel to use the feature, since Converse isn't supported. Neither Bedrock option provides Resumable Messages in AWS GovCloud. For rates on these platforms, see cloud platform pricing.